**Q: When Zoom RTMS rejects my media settings, does the error say which setting is bad, or is it one catch-all code?**

There is a general code, followed by many specific ones. In `RTMS_STATUS_CODE`, 17 `STATUS_INVALID_MEDIA_PARAMS` means invalid media params. The RTMS reference in the partner-built Zoom plugin for Claude groups codes 18 to 39 by media type:

| Media | Codes | Invalid item, in order |
|---|---|---|
| Audio | 18–24 | params, content type, sample rate, channel count, codec, data option, send rate |
| Video | 25–30 | params, content type, codec, resolution, data option, FPS |
| Deskshare (screen share) | 31–35 | params, content type, codec, resolution, FPS |
| Transcript | 36–37 | params, content type |
| Chat | 38–39 | params, content type |

Code 20, for example, is `STATUS_INVALID_MEDIA_AUDIO_SAMPLE_RATE`.